# Briefing: Zoom Device Scopes

**Where the scopes are listed.** The file `skills/oauth/references/granular-scopes.md` belongs to the oauth skill of the Zoom plugin, a partner-built Claude plugin hosted in Anthropic's knowledge-work-plugins repository on GitHub. It pairs Zoom API endpoints with their granular OAuth scopes and names developers.zoom.us/docs/integrations/oauth-scopes-granular, part of Zoom's developer documentation, as where its content comes from.

**Common trait.** Every device scope below is listed with a suffix, either `:admin` or `:master`. None appears in unsuffixed form.

**Zoom Phone Appliance (ZPA).** Five endpoints use the `device` prefix, and each is listed with both `:admin` and `:master`:

- Upgrading ZPA firmware or app: `device:write:zpa_os_app`
- Getting ZPA version info: `device:read:list_zpa_versions`
- Assigning a device to a user or common area: `device:write:zpa_device`
- Deleting a ZPA device by vendor and MAC address: `device:delete:zpa_device`
- Getting Zoom Phone Appliance settings by user ID: `device:read:user_setting`

**Groups and associations.** Getting ZDM group info lists `device:read:list_groups:admin` and `device:read:list_groups:master`. Assigning a device to a group lists `device:write:group:admin` and `device:write:group:master`. Changing a device association has a single entry, `device:update:zdm_device_assignment:admin`.

**H.323/SIP devices.** These endpoints have their own prefix, `h323_device`, and are limited to `:admin`. The scope to create a device is `h323_device:write:device:admin`, to update one is `h323_device:update:device:admin`, to delete one is `h323_device:delete:device:admin`, and to list all of them is `h323_device:read:list_devices:admin`.